When two configuration sources disagree in Claude Code, the higher-priority one applies. A developer's global `~/.claude/settings.json` ranks lowest. The team's `.claude/settings.json`, shared in Git, sits above it, and the personal project file `.claude/settings.local.json` sits above that. Command-line arguments, which last for a session, outrank all three files. At the top is the enterprise-wide tier that neither user nor project settings can override: managed settings, delivered as server-managed or endpoint-managed configuration.